**Reading an event log from a Claude Managed Agents session**

Suppose a TypeScript client prints the type and `processed_at` of some of the events that arrive on a session's stream. `processed_at` is the ISO 8601 field that is set when an event finishes processing. The IDs below are placeholders.

| Line | ID | Type | `processed_at` |
|---|---|---|---|
| 1 | A | `user.message` | `null` |
| 2 | A | `user.message` | timestamp |
| 3 | B | `user.custom_tool_result` | timestamp |
| 4 | C | `user.interrupt` | `null` |
| 5 | C | `user.interrupt` | timestamp |

Lines 1 and 2 are one message, not two. The first line shows it waiting in the queue, and the second shows it after the agent processed it.

Line 3 has no `null` partner, and none is missing. `user.custom_tool_result` is one of three types, with `user.tool_result` and `user.define_outcome`, that are processed on receipt. Their echo already holds a timestamp.

Lines 4 and 5 show the ordinary life of an interrupt: queued, then processed. Had the client sent it while the session was paused at its budget, the log would contain neither line. Such an interrupt is accepted, ignored, and never put on the stream.

Code that turns lines 1 and 2 into UI state looks like this, with `onQueued` and `onProcessed` written by the application:

```ts
for await (const event of stream) {
  if (event.type === 'user.message') {
    if (event.processed_at == null) onQueued(event.id)
    else onProcessed(event.id, event.processed_at)
  }
}
```

The server assigns `event.id`, so a message drawn on screen before the echo arrives has to be linked to that ID by the application. The usual means are the return value of `events.send()` or first-in, first-out ordering.